**Why a Claude Managed Agents tool call is waiting on you**

A tool call can stop short of executing and wait for the client's verdict. Tools under the `always_ask` permission policy pause this way, and tools under `auto` do so when no determination was reached, so choosing `auto` doesn't remove the need to handle approvals. A Python client on the beta event stream spots the pause in an `agent.tool_use` or `agent.mcp_tool_use` event whose `evaluated_permission` field is `"ask"`.

```python
def is_paused(event):
    return (
        event.type in ("agent.tool_use", "agent.mcp_tool_use")
        and event.evaluated_permission == "ask"
    )
```